**Q: Before I open a pull request against anthropic-sdk-typescript I want to run the test suite. Does anything need to be running first?**

For most tests, yes. The CONTRIBUTING.md of the Anthropic SDK for TypeScript says that most tests require a mock server, a stand-in for the real API, set up against the OpenAPI spec. The mock server that it links to is steady, at github.com/dgellow/steady. Start it with the repository's script:

```sh
$ ./scripts/mock
```

Then run the tests with `pnpm`, the package manager that the repository uses:

```sh
$ pnpm run test
```